**A tour of an EFS customer-held S3 bucket, prefix by prefix**

An Amazon S3 bucket that a customer holds for Enterprise Frontier Safeguards (EFS) is divided by key prefix, and the CloudFormation template ties Anthropic's IAM roles to particular prefixes. This tour covers the areas used by the transcripts, review and verify roles.

The first stop is `transcripts/`. Through `anthropic-efs-${RoleDigest}-transcripts`, Anthropic writes transcripts here, lists them and permanently deletes them. Reading is missing from that list: the transcripts role cannot read a transcript, and the review role, `anthropic-efs-${RoleDigest}-review`, cannot either.

Nested inside is `transcripts/test-setup/`, the only place where sessions with source identity `anthropic-efs-transcripts-check` have S3 grants. The setup check can put a probe object there (with SSE-KMS, the stack's key ARN and `If-None-Match`), list versions, and remove the probe with `s3:DeleteObject` or `s3:DeleteObjectVersion`.

Four prefixes hold review files. The review role writes, reads and lists `review-cases/`. It writes `review-summaries/` and `review-notices/` without holding `s3:GetObject` on them. The customer's answers go in `review-responses/`, which the role reads and lists but never writes, changes or deletes.

The inventory reports sit under `inventory/` and `safeguards-data/inventory/`. Those two prefixes are the whole scope of the `s3:ListBucket` grant held by the verify role, `anthropic-efs-${RoleDigest}-verify`, which serves "Test setup" and later checks.

Bucket-level settings belong to no prefix. The verify role inspects them with read-only statements: `ReadBucketTags`, `ReadIntelligentTieringConfiguration` and `ReadBucketConfiguration`. The last includes `s3:GetBucketLocation`, `s3:GetBucketOwnershipControls`, `s3:GetBucketObjectLockConfiguration`, `s3:GetBucketRequestPayment`, `s3:GetReplicationConfiguration`, `s3:GetMetricsConfiguration` and `s3:GetInventoryConfiguration`.